**Change ticket: sign agent tokens for the build tools gateway (Kubernetes)**

*Purpose.* Our self-hosted Claude Managed Agents server will sign agent identity tokens so that the MCP gateway at `tools.example.com` can tell which agent is calling.

*1. Key.* At the top of the extracted archive:

```bash
mkdir -m 700 agent-identity
openssl genpkey -algorithm RSA -pkeyopt rsa_keygen_bits:2048 -out agent-identity/signing-key.pem
```

The matching public keys are published at the issuer URL before step 2.

*2. Secret.*

```bash
kubectl -n cma-server create secret generic cma-agent-identity --from-file=agent-identity/signing-key.pem
```

Set `server.agentIdentity.secretName` to `cma-agent-identity` in the values file of the server chart.

*3. Settings file.* Add `tools.example.com` to `mcp.allowed_hostnames`, then add:

```yaml
agent_identity:
  issuer: https://agents.example.com
  key_file: /run/cma-server/agent-identity/signing-key.pem
  direct:
    audiences:
      - audience: https://tools.example.com
        urls:
          - https://tools.example.com
```

The `audience` value is an `https://` URL that identifies a single receiver. The entries in `urls` are prefixes: they determine which MCP servers may be sent a token for that audience.

*4. Rollout.* Use the procedure for applying a change to the settings file. It applies on Kubernetes, and to any change that touches only settings or key files.

*Alternative raised by the approver.* The private key doesn't have to exist as a file. The `kms_key` setting uses AWS KMS or Google Cloud KMS, and `key_secret` uses our secret manager. The server supports four secret managers for vault credentials: HashiCorp Vault, AWS Secrets Manager, Azure Key Vault, and Google Cloud Secret Manager. We deferred that choice to a separate ticket.